The cold-start-interview skill of the commercial-legal plugin in Anthropic's anthropics/claude-for-legal repository ends with a summary and proposed next steps. It tells Claude to report what it heard, confirm the practice profile is written, and ask "What did I get wrong?" Claude then offers a test review with "Want to throw a contract at me?" If a CLM (contract lifecycle management system) is connected, Claude also offers to bulk-load the renewal register.